**Setting the policy that incident history cannot supply**

Some on-call decisions cannot be mined from past incidents: deploy windows, severity norms, routing, who owns escalation, the escalation timeout and fallback, the alert-rule install mode, and paging thresholds. For thresholds, alert history does provide suggested values, but a person gives the answer. Collecting these takes roughly 15 minutes and completes the policy file `ONCALL.md`, which a human must sign off before setup continues. In Anthropic's On-Call Kit (GitHub: anthropics/oncall-kit), this question session with Claude is Phase 2, Interview.